**The settings record in Claude Tag**

A settings record is what Claude Tag holds for a Slack channel or workspace that is "set up". In the Claude Tag API (beta, Claude Enterprise organizations only), the record decides visibility: with one, the channel or workspace has an API ID and shows up in list responses, and without one it has neither. The API's lists therefore cover set-up channels only. For every channel in a workspace, ask Slack, which keeps the complete list.